The `thinking` configuration that existing code sends is one of the things to verify before moving a Claude API workload to a cheaper model tier, because the target model may reject it. The same check covers the other request parameters and the effort levels. Support varies by model, so confirm what the target tier accepts first, then reset effort to that tier's default and run the eval.